Following her team's naming convention, Mei called her Claude Opus 4.8 deployment `finance-mail-prod` in Microsoft Foundry. The accountants' mail add-in doesn't offer it, so she listed the name in the add-in's configuration and then went looking for a rename button.

Neither attempt can succeed. On Foundry direct, where the add-in calls the organization's Foundry resource directly, Claude for Outlook ignores any deployment that doesn't have its default name. That holds even if the `available_models` key in the manifest or bootstrap response lists the custom name. A Foundry deployment's name also can't be changed.

Mei creates a new deployment of Claude Opus 4.8 and keeps the default name, `claude-opus-4-8`. Since the add-in checks deployments only when it connects, some accountants may need a new sign-in. She first tells them that logging out deletes saved Outlook conversations, writing style, and what Claude has learned about their writing.